Claude Desktop on Claude for Government can tell you how large a conversation has become, counted in tokens (each one about a word or a part of a word). That figure appears in a note starting with the words **This conversation is long**. Continuing is allowed. Bear in mind that until Claude compacts the conversation by summarizing its earlier part, longer conversations use more of your allowance.